**Q: I keep designing a new filter control, then finding out in review that another team shipped something similar last year. Can Claude help me catch that earlier?**

Yes. The workflow for this is a pattern consistency audit, a design use case for Claude Cowork that is estimated at about 10 minutes. You run it before proposing anything new. Claude looks across your product for every existing surface that already solves the same design problem, then recommends which of those patterns to reuse. For a filter control on a search results page, for example, Claude would gather the places where the product already filters content and tell you which approach to adopt and why.